Owen is the only technical person at a twelve-person accounting office. He wrote a helper that lets Claude look up entries in the office's shared spreadsheets, but he has no hosting budget, no wish to open ports, and colleagues who have never used a terminal.

He should ship it as an MCP Bundle (MCPB) and skip the remote connector, which would run on his own servers via HTTPS. An MCPB is a `.mcpb` file that Claude Desktop installs as a desktop extension. It gives a one-click install with a bundled Node.js runtime and no dependencies to manage, and it needs no cloud infrastructure, VPN configuration, or firewall rules. Owen writes the server in Node.js, which is included with Claude Desktop on macOS and Windows, packs it with `mcpb pack`, and shares the file with the office.